# Decision Guide: Choosing an Invite Request in Anthropic's Beta Organization API

An invite in Anthropic's beta organization API asks a user to join an organization. The questions below lead to the request that creates or reads one.

**Does a new person need to join the organization?** Use Create Invite. It invites a user by email, and it is sent with the `POST` method:

```
POST /v1/organizations/invites
```

**Is the goal to see the organization's invites?** Use List Invites. The path matches that of Create Invite, so the method decides the outcome: `GET` lists the invites, while `POST` invites a user.

```
GET /v1/organizations/invites
```

**Is the ID of one particular invite already known?** Use Get Invite, which retrieves an invite by ID. The method is again `GET`, and the ID takes the place of `{invite_id}` at the end of the path:

```
GET /v1/organizations/invites/{invite_id}
```

**Does the code handle a `BetaOrganizationInviteActor` value?** Plan for more than one type. `BetaOrganizationInviteActor` is a union, meaning that a value can be any one of its member types, and it has five members. Among them are a user actor (`BetaOrganizationInviteUserActor`), a service account actor (`BetaOrganizationInviteServiceAccountActor`) and an Admin API key actor (`BetaOrganizationInviteAdminAPIKeyActor`). Code written for only those three would leave two members of the union uncovered.